A hillclimb adapter, the component that reads an eval run directory, has a single obligation, expressed by one signature:

```
adapter.load(path) -> dict
```

It takes a path and returns a dict that matches the hillclimb state schema (v2). No other contract applies. The renderer, which builds `report.html` from that state, has no opinion about where the data came from, so state produced by the built-in adapter and state produced by a hand-written one are both acceptable input.